From a scheduled shell job, a birdwatching club's newsletter tool calls Claude through the `ant` CLI. The maintainer exported the keyless sign-in variables plus `ANTHROPIC_WORKSPACE_ID`, copying what works in the club's SDK-based app, but the CLI seems to disregard the workspace.

It does. Without a profile, the `ant` CLI does not pass `ANTHROPIC_WORKSPACE_ID` into the Workload Identity Federation token exchange. The fix is a federation profile, a named configuration file, that sets `workspace_id`. Saved as `<config_dir>/configs/newsletter.json`:

```json
{
  "version": "1.0",
  "authentication": {
    "type": "oidc_federation",
    "federation_rule_id": "fdrl_...",
    "identity_token": {
      "source": "file",
      "path": "/var/run/secrets/anthropic.com/token"
    }
  },
  "organization_id": "<organization UUID>",
  "workspace_id": "wrkspc_..."
}
```

The job then selects the profile by name:

```bash
export ANTHROPIC_PROFILE="newsletter"
```

On Linux and macOS, `<config_dir>` is `~/.config/anthropic` unless `ANTHROPIC_CONFIG_DIR` is set.